**A 404 when reading an organization webhook with Terraform**

A 404 from the API while Terraform reads an Anthropic organization webhook endpoint can point to either of two documented causes. The `org:admin` token in use may be tied to a non-default workspace, or the organization may not have had the feature enabled by Anthropic. Both conditions apply to `anthropic_beta_organization_webhook`, a data source in the Anthropic Terraform provider (public beta) that requires an organization-level credential because its endpoint belongs to the organization rather than to a workspace.